**`denyWrite` in `SandboxFilesystemConfig`**

`denyWrite` takes an array of file path patterns that are denied write access in sandbox mode. It belongs to `SandboxFilesystemConfig`, the type of `sandbox.filesystem` in the TypeScript Agent SDK, is optional, and defaults to `[]`. One rule applies to files in the session's working directory: to block sandboxed writes to such a file, list its absolute path. For a session working in `/home/dev/project`, the entry looks like this:

```typescript
sandbox: {
  enabled: true,
  filesystem: {
    denyWrite: ["/home/dev/project/package.json"]
  }
}
```